`nbf`, `exp`, `iat` and `jti` support the time and replay checks on a Claude Managed Agents workload authorization grant, a short-lived agent JWT in beta. Before issuing a token, check that the current time falls between `nbf` (not-before time) and `exp` (expiry time). If your server also checks `iat`, the signing time, allow a few seconds of clock skew. Finally, confirm that you haven't already accepted a grant with this `jti`.